Asked for 20 rows, the API returned 14, so the sync job at a podcast network concluded that it had everything a Claude role grants. Permissions that producers clearly use never reached the network's database.

A short page is not an end marker when listing a custom role's permissions in the Claude Enterprise Admin API. `GET /v1/organizations/rbac_roles/{rbac_role_id}/permissions` omits rows for features that are not enabled for the organization. As a result, a page might hold fewer rows than `limit` while `has_more` is still `true`.

List responses for both roles and permissions contain three fields: `data`, `has_more` and `next_page`. The job should decide whether to continue from `has_more`, not from the length of `data`. A final page looks like this in its paging fields:

```json
{
  "has_more": false,
  "next_page": null
}
```